**How to end a running async tool call early (Claude Messages API)**

An async tool call is one that your application first answered with a `tool_result` whose `status` is `"running"`, promising a later result. Follow these steps when you stop work on the conversation, for example after a user cancels, and you can no longer send the call's true outcome.

1. **Write the `failed` result.** Open its `content` with whatever identifies the work, such as a job ID. Follow with any output that Claude hasn't received yet. Close with the sentence `This tool call was stopped before it finished. Its outcome is unknown.`

```json
{
  "type": "tool_result",
  "tool_use_id": "toolu_01",
  "content": "Job 12: FAILED test_login. This tool call was stopped before it finished. Its outcome is unknown.",
  "status": "failed"
}
```

2. **Decide whether to add or replace.** Look at the call's last result in `messages`. When a response from Claude comes after it, add the new result. When no response follows it, overwrite that last result instead of adding a second one. If the result you overwrite is a progress update (a later running result that carries partial output), copy its output into the `failed` result, because otherwise that output disappears.

3. **Answer any open tool call.** The last response in `messages` may contain a `tool_use` block with no result. A typical case is a held call to `wait`, the tool that Claude calls when it has nothing to do until a result arrives. Put its answer in the same message as the `failed` result. The recommended text for a wait call is `A result arrived.`